Session runtime is not included in the dollar figures that Anthropic gives for Claude Opus 5.5 with Claude Haiku 5.5 subagents; those figures are list-price token costs that assume 5-minute prompt caching. They come from an internal benchmark of 134 coding tasks on repositories, where hidden tests decide pass or fail and every task was attempted five times in each of three runs. Only a single predefined agent served as subagent, and both inline agents and dynamic workflows were off. The orchestration was Claude Managed Agents' own, of the `multiagent_20261001` type.